Every month, an engineer at a property management company tries to work out what his maintenance-ticket agent's memory cleanups cost. His workaround is a spreadsheet that guesses token counts from transcript lengths.

Those cleanups run as dreams in Claude Managed Agents, a research preview feature in which an asynchronous job rebuilds a memory store from the existing store and past session transcripts. The guessing is unnecessary, because the dream resource carries a `usage` field with the exact token totals behind the bill. The C# and Go SDKs spell it `Usage`. In Python, he retrieves the dream by ID and reads the field:

```python
dream = client.beta.dreams.retrieve(dream.id)
print(f"status={dream.status} input_tokens={dream.usage.input_tokens}")
```

The values update while the dream is `running`. After a cancellation they might keep changing for a few seconds, so he polls until `usage` stabilizes before recording a final count.